Root-level `.claude/skills` is the directory Claude Managed Agents (beta) reads skills from when a session mounts a GitHub repository. Adding a `github_repository` resource to the session is enough: the skills stored in that directory are loaded along with the mount. Discovery runs a single time per session, and it looks at the repository state checked out at session start. Which branch or commit that is depends on the resource's `checkout` field, which falls back to the repository's default branch.